"AI as an Engineering Leadership Multiplier" is a webinar listed on claude.com with the date Oct 8, 2026, and a time slot of 12:00–1:00 PM PT. Its featured speaker is Sudheer Anne, Head of Engineering, Capital at Stripe. The session belongs to a series called Guest Lecture: Leadership in Engineering, and the listing states that the views expressed are the speakers' own, not Anthropic's.